**Earlier thinking can be dropped when resuming old Claude Code conversations**

Resuming a conversation that began on Claude Code 2.1.286 or an older version may lose the thinking that the model produced earlier in it. This became possible on November 4, 2026, with version 2.1.318. The cause was a removal: that release took out the safeguard that had preserved such thinking, a fix first shipped in 2.1.288.